Safeguards differ between two consecutive Mythos releases. Claude Mythos 5, the successor to the invitation-only `claude-mythos-preview`, ran without safety classifiers and so never stops with a refusal. Claude Mythos 5.1 came next and runs safeguards that vary with the access program. Changing a model ID from `claude-mythos-5` to `claude-mythos-5-1` therefore calls for a new branch in the response handling, one that deals with `stop_reason: "refusal"`.